**Q: To save time I put our whole internal network range in `upstream.allowed_ips` on the MCP tunnel proxy. It's all internal, so that's harmless, isn't it?**

Tighten it. For MCP tunnels on Claude Platform (research preview), `upstream.allowed_ips` is the proxy's primary defense against SSRF, or server-side request forgery. Listing an entire internal network works against the purpose of that setting.

The guidance is to enter the smallest CIDR ranges that still cover your MCP servers. Work out which addresses your upstream MCP servers actually use, and allow the narrowest ranges that contain them. If those servers occupy one small subnet, list that subnet in place of the broad range you configured.